Research on a drug or biologic must place the product on one of four pathways: NDA for a new chemical entity (NCE), ANDA for a generic, 505(b)(2) for a modified approved product, or BLA for a biologic. It must also record OTC/Rx status, controlled schedule, NCE status, CFR references, the reference drug and the pathway's clinical data needs. IND requirements and clinical hold risks, ICH E6 (GCP), E9 (statistics) and E10 (control group), pediatric and geriatric needs, and manufacturing/CMC considerations for biologics complete the list. Anthropic's clinical-trial-protocol skill, in its healthcare plugin, sets these as quality checks for Claude's research step.